**After reading `metadata`, where do the files go?**

Your `--on-work` handler or spawn script has retrieved a Claude Managed Agents (beta) session and found an S3 path in its `metadata`. The file itself is still outside the self-hosted sandbox, and Anthropic isn't going to mount it. The remaining step is to bring it in, and to finish doing so ahead of the first tool run in that session. As for the destination, session-specific files are staged into the working directory.